**Q: I added a folder on another computer to my sandbox deny paths in Claude Code. It's blocked now like any other deny path, isn't it?**

No. Claude Code doesn't enforce sandbox deny paths that are on another computer, so listing that folder doesn't block it. You'll see one of these warnings:

```
sandbox deny path on another computer is not enforced
Sandbox deny paths on another computer are not enforced
```

To deal with it, open your project folder and run:

```
claude doctor
```

Run from the project folder, the command lists the deny paths that are on another computer and shows how to block them. Until you follow those steps, treat the paths as unprotected by the deny entry.